**Q: I'm new to MCP's HTTP headers. If a value looks like Base64, say `SGVsbG8=`, should my server decode it automatically?**

Only when the full wrapper is present. MCP SEP-2243 (created 2026-02-04), which mirrors JSON-RPC body fields into HTTP headers on the Streamable HTTP transport, marks encoded values with the prefix `=?base64?` and the suffix `?=`. When either marker is absent, the server handles the value as a literal string and does not decode it:

```
=?base64?SGVsbG8=?=   decoded to "Hello"
SGVsbG8=              literal (prefix missing)
=?base64?SGVsbG8=     literal (suffix missing)
```

So your example, `SGVsbG8=`, stays exactly `SGVsbG8=`. Looking like Base64 is not enough to trigger decoding. The SEP is a historical record, and the current MCP specification has the authoritative rules.